To keep a history of review cases, a developer at a crossword-puzzle publisher plans a nightly job that copies each file elsewhere before it can be overwritten.

An Amazon S3 bucket set up for Enterprise Frontier Safeguards (EFS) on Claude Platform already keeps earlier versions for a time. When a review file (a case, summary, notice or response) expires, is replaced or is deleted, it stays as a noncurrent version. That version lasts for `ReviewExpiryDays` again, the CloudFormation template parameter that defaults to 2555 days. A case's earlier versions therefore remain readable by users who hold `s3:GetObjectVersion` and `s3:ListBucketVersions`. Summaries are the exception: their noncurrent versions last at most 3 days.

The same behavior affects cleanup. An ordinary delete leaves the noncurrent version behind, so removing a review file at once means deleting all of its versions.